A freelance developer named Aiko is quoting a job for a client who wants help with customer messaging from planning through implementation. She wants to know how much of that ground one Claude add-on covers before she commits to using it.

The Knock plugin in the Claude plugin marketplace includes seven skills, each addressing one part of building notifications with Knock:

- `knock-cli`: working with the Knock CLI
- `knock-in-app-ui`: Knock in-app UI in a web app
- `knock-lifecycle-opportunities`: finding lifecycle messaging opportunities in a codebase
- `knock-migrate-to-knock`: mapping existing messaging infrastructure to Knock
- `knock-notification-best-practices`: designing, writing and implementing notification systems
- `knock-product-messaging-strategy`: designing a cross-channel messaging system
- `knock-setup`: connecting Knock to a coding agent and building workflows

Alongside these seven skills, the plugin has an MCP connection to mcp.knock.app. Aiko can match each stage of her client's project against this list.